Test scores are in for the instruction packages behind a landscaping franchise's Claude-based crew assistant. Four look bad, and the maintainer's instinct is to rewrite them all from scratch.

The packages are Agent Skills, and the kind of evaluation failure indicates which action to take:

| Skill | Evaluation signal | Action |
| --- | --- | --- |
| Irrigation checks | Trigger accuracy is declining | Update the description or instructions |
| Planting plans | Coexistence conflict with the garden-design Skill | Consolidate the overlapping Skills or narrow their descriptions |
| Job estimates | Output quality is consistently low | Rewrite the instructions or add validation steps |
| Pest notes | Failures persist across updates | Deprecate the Skill |

Trigger accuracy means activating on the right queries only. A coexistence conflict means one Skill degrades another. The estimates Skill is the rewrite candidate, while the pest Skill, already revised several times without success, should be retired.